The `mcp-auth-method-selection` skill belongs to MCP Connections - Automations.app, a plugin by Automations.app in the Claude marketplace. Its job is to choose or review a documented external MCP authentication mechanism without exposing secrets. The options it covers include OAuth, custom header API keys, bearer tokens and truly public tools.